An insurance analyst has a claims-processing job to automate and can't tell how to arrange the AI agents. Anthropic's article "Common workflow patterns for AI agents—and when to use them" (March 5, 2026) offers four questions for deciding. Can a single agent handle the task effectively? If so, don't use workflows at all. Does the task have clear sequential dependencies? Then use a sequential workflow, which runs tasks in a fixed order. Can subtasks be processed independently and simultaneously, and would faster completion help? Consider a parallel workflow, which runs independent tasks across agents at once. Does quality improve meaningfully with iterative refinement? Consider an evaluator-optimizer pattern, where one agent generates and another evaluates in a loop. If one agent isn't enough and each claims step needs the previous step's output, the answer is sequential.